A network engineering instructor wants a real example for a lecture on why a company might care which route its model requests travel. ASAPP's use of Claude in Amazon Bedrock fits. Nirmal Mukhi, VP of AI Engineering at ASAPP, a company that builds AI-driven customer service, explained the choice in Anthropic's case study: "A key advantage of accessing Claude in Amazon Bedrock is the enhanced security. Our requests never traverse the public internet and are encrypted end-to-end." He went on to say what that means for the business: "We can handle sensitive customer data without compromise, which is essential for our enterprise clients." With ASAPP's initial AI provider, requests had gone over the public internet, and ASAPP had to remove sensitive information from them first.